**For live streaming a Zoom Video SDK session, I believe the stream and its status are updated through separate endpoints, both with PATCH. Correct?**

Correct. The Zoom Video SDK API puts the live stream at `/videosdk/sessions/{sessionId}/livestream`, where GET returns the live stream details (`getLiveStreamDetails`) and PATCH updates the live stream (`sessionLiveStreamUpdate`). The livestream status has its own path one level down, and you update it with `PATCH /videosdk/sessions/{sessionId}/livestream/status` (`sessionLiveStreamStatusUpdate`). The status of the session itself works differently: `/videosdk/sessions/{sessionId}/status` is updated with PUT, so the method doesn't carry over between those two `status` paths.